`meta` is an optional object on `Example`, the record for one test case in a hillclimb `state.json` (schema v2, claude-api skill eval reports). Its type is `{ [k]: any }`, so any key can hold any value. The schema defines it as arbitrary sidecar data, meaning extra information that travels alongside the case's `id`, `prompt` and `results`.

```ts
meta?: { [k]: any }
```